**`anthropic_federation_rule_workspace`: one extra workspace per resource**

Each instance of this Anthropic Terraform provider resource enables a federation rule in one workspace in addition to the one named by the rule's own `workspace_id`. Terraform keeps that workspace enabled. Should someone disable the rule there outside Terraform, the next `terraform plan` displays the change, and the next `terraform apply` turns the rule back on in that workspace. While the rule has `applies_to_all_workspaces = true`, it is enabled everywhere anyway, and these changes only edit its `workspace_ids` list.